Tab details currently reach Claude as a home-made sentence in a warranty-registration agent: the code glues the page title and address into a string after each load. The developer would prefer a structured way to say which tab is open.

The browser use tool on Claude Platform (`browser_toolset_20260801`) has a content block for this. The `tool_result` that answers a `navigate` call reports the loaded tab in a `browser_state` block, and a short text block can sit beside it. The result's `content` looks like this:

```json
[
  { "type": "text", "text": "Navigated to https://example.com/docs" },
  {
    "type": "browser_state",
    "tabs": [
      {
        "tab_id": "tab-1",
        "title": "Documentation",
        "url": "https://example.com/docs",
        "active": true
      }
    ]
  }
]
```

The tab entry holds `tab_id`, `title`, `url`, and `active`. The agent's executor, the code that drives the browser and produces results, fills them in, and the enclosing result also carries `tool_use_id` and `"toolset_name": "browser"`.